At a travel agency, the booking system issues tokens and serves its API from one host, and the route Claude needs sits in the same folder as the address that issues tokens. Claude's calls to it get HTTP 403 with a reason beginning "request blocked: this credential lists allowed API paths".

This is an authorization server connection in Claude Tag's federated agent access, where **Allowed API paths** limit which paths Claude may call. Two kinds of path need a different fix from listing them: a path that contains something that can't be listed, and a path in the token endpoint's folder.

The agency's engineer can have Claude use another path. Otherwise, he puts the API on a different host, and an admin connects the server again with **Allowed API hosts** that don't cover the token endpoint's host.